An analyst preparing a slide on AI coding tools needs reported figures from a real company, each with a clear owner, because his manager rejects numbers that nobody stands behind.

Anthropic's customer case study on Headstart, an AI-native software development company, lists three results that Headstart achieved with Claude. Software development became 10-100x faster. Claude wrote 90-97% of client code. Project timelines dropped from months to weeks.

The analyst should label all three as claims from the Headstart case study about one company's client work. The ranges need to stay ranges on the slide: the speed figure runs from 10x to 100x, and the share of code written by Claude runs from 90% to 97%. The case study's headline uses the top of the range, saying "up to 100x."